Some of the notes that Idris, a nonprofit fundraiser, leaves on a Claude Slides deck are reminders for a colleague, and others are changes he wants Claude to act on. He has been posting a note and then retyping the same request in the chat.

The comment box makes that second step unnecessary. On a Claude Slides deck or a Claude Design design, a "Send to Claude" checkbox sits before the send button, and it sets whether the comment also goes to Claude as a request. Idris checks it for a change he wants Claude to receive and leaves it clear for a note meant only as a comment. Access level is the limit here: a person with view-only access to the deck or design can't add comments at all.